An MCP (Model Context Protocol) server can run in one of two places: locally or at a public URL. When it runs locally, Claude Code starts it on your own computer, and you are its only user. When it runs at a public URL, both Claude Code and the Claude app can connect to it from other computers. A room booking server that only its developers use in Claude Code can stay local, while one that serves a whole company's staff needs the public URL.